A developer runs a video editing assistant on the Claude API. Whenever Claude calls her custom render tool, the chat freezes for five minutes, and users assume the app has crashed.

Async tools on Claude Platform address this. Her application answers the slow call right away with a running result, which is a `tool_result` block with `"status": "running"`. When the render finishes, it sends the real output as a late result, another `tool_result` for the same call. The agent no longer goes silent while the tool works.

Async tools are meant for custom tools that take minutes, so a render fits. She needs a model that supports async tools and a tool loop of her own. If she sends requests through the SDK or the CLI, she also needs the latest version of it.